The administrator of a company's TRES Finance account has three chores on one afternoon: check that a large transaction file has correct column headers, change an organization setting, and pass along a suggestion about the Claude Code add-on the team uses.

Three utility skills in the TRES Finance plugin, the official TRES Finance plugin for Claude Code, match those chores. The `tres-upload-tx-header-validation` skill validates the headers of bulk transaction CSV files. The `tres-settings-management` skill manages organization and platform settings via MCP. The `tres-request-skill-update` skill submits plugin feedback via MCP. The plugin's TRES Finance MCP connector is held in its `.mcp.json` file, and each of the three skills has its own folder under `skills/`.